Zero data retention (ZDR) eligibility doesn't extend to agent memory in Claude Managed Agents, apart from self-hosted Managed Agents under Legacy ZDR. The reason is that a session is stateful, with a transcript that remains until someone deletes it. The feature in question is the memory store, which carries information between sessions. It's offered as a beta on Claude Models on Google Cloud (Anthropic managed), Claude Platform on AWS, Amazon Bedrock and the Claude API.